**Q: Before I add Synthesize Bio to Claude, I'd like to know what it actually hands Claude to work with. Which tools are included, and how many?**

There are six. Synthesize Bio is a plugin that lets Claude generate and analyze gene expression data from a "virtual human" with the platform's Gene Expression Model (GEM), and its Claude marketplace listing names these tools:

- `resolve_sample_metadata`
- `analyze_gene_expression`
- `get_analysis_results`
- `get_saved_analysis_report`
- `annotate_genes`
- `get_counts_data_url`

Three of the names begin with `get_`, and the remaining three begin with `resolve_`, `analyze_` and `annotate_`. As the user, you start from a natural language prompt that describes the experiment you want, such as "KRAS knockout vs control".